A startup founder building a research assistant has seen many diagrams of ways to arrange AI agents and wonders how many of them matter once a product is live. He also wonders whether the choice makes much difference.

In its March 5, 2026 article "Common workflow patterns for AI agents—and when to use them", Anthropic said it had worked with dozens of teams building AI agents. It reported that in production, three patterns cover the vast majority of use cases. Sequential workflows run tasks in a fixed order, parallel workflows run independent tasks at the same time, and evaluator-optimizer workflows refine an output iteratively.

The choice does matter, according to Anthropic. Each pattern solves different problems, and picking the wrong one costs latency, tokens, or reliability. The founder's decision is which of the three fits his problem.